An engineering manager at a game studio noticed that developers kept adding plugin catalogs from GitHub repositories nobody on the team had looked at. He had started a spreadsheet of approved catalogs and asked people to check it first, but few did.

In Claude Code, those catalogs are called marketplaces: each one is the place Claude Code fetches a plugin from. Apart from the names reserved for Anthropic's own marketplaces, every marketplace is third-party. Rather than relying on the spreadsheet, the studio's administrator can use managed settings to allowlist marketplace sources, permitting the approved ones, or to blocklist specific sources the studio rejects. The choice then applies across the organization. A marketplace's name still says nothing about what each plugin inside it does, so the plugins in an allowed marketplace deserve review before installation as well.